A backend developer wants to borrow the Git and GitHub helper code from an agent demo for his own tool, and he needs to know how much else he would have to copy with it.

In the archived riv2025-long-horizon-coding-agent-demo repository, the answer is very little. `src/git_manager.py` has no internal dependencies and uses only the Python standard library and boto3, the AWS SDK. `src/github_integration.py` has none either, relying on PyGithub and the standard library.

The file that pulls them together is `bedrock_entrypoint.py`. It takes `GitManager` and `GitHubConfig` from `src/git_manager.py`, `GitHubIssueManager` from `src/github_integration.py`, and `MetricsPublisher` from `src/cloudwatch_metrics.py`. Since the repository is no longer maintained, its README asks anyone adapting the code to treat it as a starting point and not a production-ready template.